Sending a non-renewal notice, allowing an auto-renewal to fire, or countersigning a renewal form either binds a company to another term or ends the relationship with the counterparty. For that reason these acts are classed as consequential legal steps, while merely keeping track of a renewal date is classed as research. The distinction comes from the renewal-tracker skill, which Anthropic publishes in the commercial-legal plugin of its claude-for-legal GitHub repository.